**Questions about cost and budget signals for Managed Agents workflow runs**

These answers cover Claude Managed Agents (beta) sessions with dynamic workflows, in which the agent starts workflow runs that work through many threads.

*Does a run have spending separate from the session's?*
Its model requests are counted in the session's usage and against the session's budget.

*Can I read cost from workflow run events?*
No, they contain no usage figures. Each thread of the run reports its own `usage`. The Python SDK lists a session's threads like this:

```python
threads = client.beta.sessions.threads.list(session_id)
```

*A run sent `workflow_run.status_idle`. Was that the budget?*
The event looks the same for a budget pause and an interrupt. When the session's `stop_reason` is `budget_reached`, the budget is responsible.

*What if the session says `requires_action`?*
That stop reason means a thread waits on your client, and it leaves the budget question open. Two other signals answer it. One is a `session.thread_status_idle` from any of the session's threads with `stop_reason` `budget_reached`. The other is the session's `usage.list_cost` compared with its budget.

*Does lifting the budget always restart work?*
Only if something paused at the budget is still waiting: a run, a thread, or an ending notice that the agent hasn't read. An ending notice is what the agent receives when a run ends, and one held back by your interrupt is excluded. With nothing waiting, raising or removing the budget starts no work, and a fresh `session.status_idle` arrives that no longer has `budget_reached`.